When a streaming tool use request fails with status 400 on Anthropic's own Google Cloud platform, check whether it carries the `eager_input_streaming` field. If that field is what the API rejects, omit it and send the request without it. The error doesn't change the platform's listed status: Claude Models on Google Cloud (Anthropic managed) does support the feature, which is named fine-grained tool streaming.